**Q: When a reviewer says the Anthropic TypeScript SDK has to "match the other SDKs," what does that actually include?**

According to the CLAUDE.md contributor file in anthropics/anthropic-sdk-typescript, matching the other Claude SDKs reaches beyond the shared `x-stainless-helper` header values. It also covers header semantics, model-visible strings (text the model gets to see), and helper shapes. The file's example of a helper shape is the accumulated stream, which returns the non-streaming `Message`. Client-side policies count too, with a condition: they are covered where the TypeScript SDK has them. The non-streaming `max_tokens`/timeout guard is the example the file gives of such a policy.